**Highspot by Seismic in the Claude marketplace**

Highspot by Seismic is a plugin listed in the Claude marketplace, at claude.com/marketplace/plugins/highspot. The listing opens with a one-line tagline, "Search, share content, and take action to win deals," and offers an "Add to Claude" link.

The listing describes four things that a user can do with the plugin. A user can search for content, get answers, see analytics, and take action with personalized guidance from Highspot by Seismic. The tagline adds sharing content to that set of activities and ties them to one outcome, which is winning deals.

Sellers are the intended users. The listing speaks to the organizations that those sellers work for, inviting them to embed Highspot by Seismic tools, insights and agents "directly in your sellers' AI workflows." Two aims are attached to that embedding: accelerating sales velocity and increasing productivity, both in order to win more deals. These are the goals as the listing states them, and they are best read as the listing's own claims about the plugin's purpose.

The name of the plugin carries the name of the company behind it. According to the listing, Highspot by Seismic is part of Seismic, and the listing characterizes Seismic as "the Go-To-Market Performance company." A reader who meets both names can therefore keep them apart in this way: Highspot by Seismic is what appears as the plugin in the Claude marketplace, and Seismic is the company that it is part of.